**Q: I'm setting up a saved collection of raw HTTP requests for the Claude API, one folder per endpoint group. Which folders need a fixed beta header baked in?**

Three groups of endpoints are beta APIs that require their own `anthropic-beta` value on every single request:

| Folder | `anthropic-beta` value |
| --- | --- |
| `/v1/tunnels` | `mcp-tunnels-2026-06-22` |
| `/v1/memory_stores` and its sub-resources | `agent-memory-2026-07-22` |
| `/v1/agents`, `/v1/sessions`, `/v1/environments` | `managed-agents-2026-04-01` |

Since your collection sends raw HTTP, you have to add these values yourself. Set them per folder rather than globally, because the Claude API returns a `400` when a memory store request carries both the memory value and the Managed Agents value. Code that goes through the SDK's `client.beta` namespace gets the headers automatically. One platform differs: Claude Managed Agents for Amazon Bedrock takes `managed-agents-2026-04-01` on memory store endpoints.